# Global and regional endpoints for Claude on Amazon Bedrock

On Amazon Bedrock's `bedrock-runtime` endpoint, the prefix of a Claude model ID determines how a request is routed. The `global` prefix selects a global endpoint. Every other prefix selects a regional endpoint and is named for a geography: `au` means Australia and `jp` means Japan, for instance. The endpoint types on offer vary from model to model.

A **global endpoint** routes each request dynamically to a region with capacity available, which yields maximum availability and uptime. It adds no pricing premium, and it is the recommended option. Applications whose data residency is flexible fit it best.

A **regional endpoint**, also labeled CRIS, guarantees that data is routed through specific geographic regions. Data residency and compliance requirements call for this type. On Claude 4.5 and later models outside AWS GovCloud, it costs 10 percent more than a global endpoint.

Selecting global routing means putting `global.` in front of the base model ID. This TypeScript example uses Anthropic's Bedrock SDK with Claude Opus 4.6:

```typescript
import AnthropicBedrock from "@anthropic-ai/bedrock-sdk";

const client = new AnthropicBedrock({
  awsRegion: "us-west-2"
});

const message = await client.messages.create({
  model: "global.anthropic.claude-opus-4-6-v1",
  max_tokens: 256,
  messages: [{ role: "user", content: "Hello, world" }]
});
```

For this model, install the SDK with `npm install @anthropic-ai/bedrock-sdk@0`. The latest SDK sends API version `2026-10-21` by default, which models numbered 4.6 or lower don't support on Bedrock. The Python counterpart of the client is `AnthropicBedrock(aws_region="us-west-2")`, imported from `anthropic`.